**Q: My remote MCP server gets its credential from a `headersHelper` script. When the server rejects a call, does Claude Code even try running the script again, or does it give up right away?**

It tries once. For a server configured with a `headersHelper` script, Claude Code re-runs the helper and retries the tool call one time. If the server still refuses, you see:

```text
MCP server "<name>" rejected the credential from its headersHelper (check the helper and run /mcp to reconnect, or to authenticate if the server also uses OAuth)
```

By then a fresh helper run has already failed, so check that the script returns a credential the server accepts. Then reconnect from `/mcp`, which runs the helper again. In a Cowork session in the Claude Desktop app, `/mcp` isn't available; start a new task or chat instead.